An outdoor-apparel brand's developer maintains custom code that sums revenue per region before prompting the model, and wants to see what would replace it. With programmatic tool calling on the Claude API (code execution tool `code_execution_20260120` or later), Claude Opus 5.6 can write the loop itself and run it in a code execution container. Such a script might read:

```python
regions = ["West", "East", "Central", "North", "South"]
results = {}
for region in regions:
    rows = json.loads(await query_database({"sql": f"<sql for {region}>"}))
    results[region] = sum(row["revenue"] for row in rows)

top_region = max(results.items(), key=lambda item: item[1])
print(f"Top region: {top_region[0]} with ${top_region[1]:,} in revenue")
```

`query_database` is the brand's own tool, defined with `"allowed_callers": ["code_execution_20260120"]`. The script awaits it like a function, passes a dict of inputs, and parses the returned JSON string with `json.loads`. Only the top region and its revenue are printed.